Workload Identity Federation (WIF) is how an AWS workload authenticates to the Claude API: the workload obtains an OIDC identity token signed by AWS and exchanges it. Anthropic recommends getting that token from `GetWebIdentityToken`, an API of AWS STS (Security Token Service). The call works wherever the workload already holds AWS credentials, so it serves Lambda functions, EC2 instances, ECS tasks, and EKS pods alike.